A data engineer at a logistics firm keeps her pipelines on the company's GitHub Enterprise server. She asks Claude to follow up on her pull request and is told that it couldn't learn anything about one, although she can see it in her browser.

In Claude Code, `/ship` opens a pull request and `/steward` has Claude keep working on one that's already open. Both use the GitHub CLI, `gh`. When they print `gh couldn't tell me about a pull request here`, the words in parentheses say what failed. To see the error from `gh` itself, she runs this in her shell:

```bash
gh pr view
```

One cause is that none of the checkout's remotes is on a GitHub host that `gh` is signed in to. For GitHub Enterprise, she signs in to her server's host:

```bash
gh auth login --hostname HOST
```